`fallbacks: "default"` doesn't guarantee an answer. In the Claude API's server-side fallback beta (`server-side-fallback-2026-07-01`), this value lets a refusal's category select one retry model. The response is still a refusal in these cases:

- The selected model declines too, since routing is one level deep.
- The category has no recommended model.
- The category is excluded from server-side fallback.
- Models that you can't access were dropped, with no error, and none remains for the category.

A requested model that has no fallback models handles the request alone.